**Troubleshooting: `Missing environment variables` from `claude mcp list`**

*Symptom.* You cloned a repository whose `.mcp.json` file shares an MCP server with Claude Code. Running `claude mcp list`, which tries to connect to every MCP server and reports each one's status, shows this warning:

```plaintext
Missing environment variables: ROOMS_API_KEY
```

*Cause.* The server's entry names an environment variable instead of holding a key:

```json
"env": { "ROOMS_API_KEY": "${ROOMS_API_KEY}" }
```

At the start of a session, Claude Code swaps `${ROOMS_API_KEY}` for the value that the variable has. You haven't set the variable, so there is nothing to swap in, and the server is handed the literal text `${ROOMS_API_KEY}` where a key should be.

*Fix.* Every teammate supplies a personal key. Set yours in the shell first, then launch Claude Code. Replace `YOUR_KEY` with the real value:

```bash
export ROOMS_API_KEY=YOUR_KEY
claude
```

*A different problem: `✘ Failed to connect`.* This status means that the server didn't start. The command that starts an MCP server has to work wherever Claude Code runs it, and `claude mcp list` is the check for that. With a relative path such as `path/to/server.py`, starting `claude` from a subfolder makes Claude Code look for the file inside that subfolder, so start it in the repository's root folder. The status line doesn't say what went wrong. Run the server's start command yourself to see the real error. For a server built with the MCP Python SDK, that command can look like this:

```bash
uvx --from "mcp[cli]==2.4.0" mcp run path/to/server.py
```

`✔ Connected` means that the server started and is ready to use.